**Interactive skills and scheduled agents compared: leave tracking in employment-legal**

The Employment Counsel Plugin (`employment-legal`) in Anthropic's anthropics/claude-for-legal repository separates two ways of working. Interactive skills run when a user invokes them while working a matter. Scheduled agents run on a cadence and cover, in the README's words, "what moves while you're not looking." Leave tracking appears in both forms.

| | Interactive skill | Scheduled agent |
|---|---|---|
| Name | `/employment-legal:leave-tracker` | leave-tracker |
| Trigger | The user invokes it | Weekly on Monday by default |
| Job | Checks open leaves for deadline alerts and required decisions | Watches open leaves with hard legal deadlines and fires decision-point alerts before deadlines are missed |

The agent's watch list covers FMLA leave, state equivalents such as CA CFRA and NY PFL, USERRA leave, and ADA leave granted as an accommodation.

New leaves are recorded through a separate interactive skill, which adds an entry to the leave register, the plugin's record of leaves:

```
/employment-legal:log-leave
```

That register is written to `~/.claude/plugins/config/claude-for-legal/employment-legal/`, alongside the investigation logs and expansion trackers. Since the path does not depend on the plugin's version, an update leaves these files in place. They contain privileged and sensitive personnel information, and the README says to make sure the directory is backed up and access-controlled.

One more interactive skill applies to a narrower audience. `/employment-legal:matter-workspace` manages matter workspaces with the options new, list, switch, close and none, and it is for multi-client private practice only.